**`default_config` versus `configs` on the Claude Managed Agents toolset: are these alternatives, or do I need both?**

They are two layers, and you can use either, both or neither. On `agent_toolset_20260401`, the prebuilt tool bundle, the only required field is `"type": "agent_toolset_20260401"`.

`default_config` is a single object applied to all the tools. `configs` is an array of per-tool overrides, each naming one tool. Both layers accept the same two settings, the boolean `enabled` and a `permission_policy` object.

```json
{
  "type": "agent_toolset_20260401",
  "default_config": { "enabled": true, "permission_policy": { "type": "auto" } },
  "configs": [
    { "name": "write", "permission_policy": { "type": "always_ask" } }
  ]
}
```

Here every built-in tool is enabled and on `auto`, except that `write` waits for approval.